A platform engineer wants every developer's Claude Code session to block a risky shell command and to carry a variable naming the staging server. He writes a mod whose `settings.read` hook, the hook involved when Claude Code reads settings, returns a permission rule and an `env` entry. In testing, the command runs unchecked and the variable is absent.

These two kinds of keys don't work through that hook. Permission rules returned from `settings.read` aren't checked on tool calls, and returned `env` entries don't become environment variables. That matters for the rule in particular, because nothing was being enforced.

He should move the permission rule into a settings file. The `env` entry can go in a settings file as well, or the mod can set the variable itself with `$.env.set`.